**Q: Inputs for the skill-creator Post-hoc Analyzer?**

The Post-hoc Analyzer, the agent in Anthropic's skill-creator plugin (`anthropics/claude-plugins-official`) that explains the result of a blind comparison between two skills, receives seven parameters in its prompt:

- `winner`: "A" or "B", taken from the blind comparison
- `winner_skill_path`: the path to the skill that produced the winning output
- `winner_transcript_path`: the path to the winner's execution transcript
- `loser_skill_path`: the path to the skill that produced the losing output
- `loser_transcript_path`: the path to the loser's execution transcript
- `comparison_result_path`: the path to the output JSON of the blind comparator, the agent that picked the winner
- `output_path`: where to save the analysis results